**Which gateway responses trigger the fallback to the built-in Auto mode check?**

For Claude Desktop on an LLM gateway, Claude Code's built-in safety check steps in, with a card or notice, in three situations until it ends on February 16, 2027:

* The provider's review returns no result.
* The provider says it doesn't run the review or has turned it off.
* The request gets `400`, `403`, `422`, or a `500` or `502` lacking a `request-id` response header, and a resend without the review request succeeds.

One exception applies if Anthropic ended the check early for your organization. Code sessions then get no takeover when the result is missing or when the gateway or provider refuses the request for the review.